**Pilot group rollout for the Claude for Microsoft 365 add-in**

A pilot group is the recommended starting point when deploying the Claude for Microsoft 365 add-in from a custom manifest in the Microsoft 365 Admin Center. The admin assigns the add-in to that group first, confirms that it functions, and then widens assignment. Assignment can be changed later without redeploying. One extra step applies if the enterprise application requires assignment: the new users must be assigned there too.